**Q: Getting a 400 from the Gateway we use with Claude Code. Our client has a bug that sends `model` as a number. I thought the Gateway forwarded whatever it received?**

It used to forward such values, but not any more. Claude Code 2.1.221 (August 4, 2026) changed the Gateway's validation of the `model` field so that non-string values are rejected with a 400 error instead of being forwarded. A number is not a string, so your request is stopped at the Gateway. Fix the client so that it sends `model` as a string, for example:

```json
"model": "claude-opus-5"
```

Any other non-string type in that field is rejected with the same 400.